Sometimes an agent is halfway through a turn, perhaps in the middle of a series of tool calls, when outside guidance would help. Claude Managed Agents covers this case by letting the session, meaning the run started from a stored agent, turn to an advisor at that point. The developer switches this on in the `multiagent` configuration by adding `advisor: {type: "enabled", model}`.